**Two merges land a minute apart. Does `ant apply` lock against concurrent runs?**

Only in a narrow case. `ant apply`, which syncs Claude API resources from files and records them in the lockfile `claude-lock.json`, stops a second run only if the same user starts both on the same machine with the same lockfile. Outside that case, keeping it to one apply at a time is your job.

In GitHub Actions, two settings handle this. `concurrency: ant-apply` on the job serializes the runs, and checking out `ref: main` gives a queued run the tip of `main`, including the lockfile commit from the run before it. The relevant excerpt:

```yaml
jobs:
  apply:
    concurrency: ant-apply
    steps:
      - uses: actions/checkout@v5
        with:
          ref: main
```